Anthropic's single-agent-loop-kit supplies starting templates for the pieces created when a subagent is folded into the main agent. A new skill begins from `templates/skill-template.md`, and `/skill-creator` can draft the skill and check it. Each new tool that replaces one of the subagent's API calls begins from a separate template, `templates/tool_spec.md`.